An IT architect whose colleagues manage projects in Smartsheet through Claude conversations asks where the vendor intends to take this next. In Anthropic's case study, Smartsheet described three efforts under way. It was expanding its MCP server toward parity with what users can do inside the product itself. It was growing its internal connector ecosystem from five to more than 20. Its engineering team was continuing to deepen agent-first workflows across 52 teams. Ravi Soin, Smartsheet's Chief Information & Security Officer, stated the goal: "The endgame is simple: every corporate system, reachable through Claude. MCP is how we get there." The architect should treat parity and the 20-plus connectors as stated directions that were not yet complete.